**Where do batch refusals show up, and what happens to them next?**

Look in the batch's results: on Claude Platform, that is where refused requests from a batch are found. Say a developer submits product descriptions for summarizing and the model declines a few. Reading through the results reveals which ones. The retry takes the form of another batch containing those requests, addressed to a different model than the one that refused them. Claude Platform calls this pattern retrying refused batch requests.